The useful details of a customer call usually sit in the middle of the transcript, and the summary tends not to carry them. On that reasoning, Claude is instructed to read the whole transcript when gathering the facts for a proposal. The instruction appears in the discovery extraction reference for the proposal-builder skill in Anthropic's Small Business plugin, which ranks call and meeting transcripts as richer than any other form of input an owner supplies.